**Discovery and capabilities in stateless MCP**

The Model Context Protocol (MCP) once opened every connection with an initialization handshake in which client and server exchanged versions and capabilities. SEP-2575, "Make MCP Stateless", a Standards Track proposal created on 2025-06-18, removed that handshake and split its jobs into separate parts. The proposal has Final status and is preserved as a historical record of the accepted design. Later protocol changes are not reflected in it, so the current MCP specification is the authority for requirements.

For information flowing from server to client, SEP-2575 introduced a discovery RPC named `server/discover`. Through it a server advertises the protocol versions it supports, its capabilities and other metadata, and clients can adapt to different server implementations. The TypeScript schemas are:

```ts
export interface DiscoverRequest extends Request {
  method: "server/discover";
  params?: {};
}

export interface DiscoverResult extends Result {
  supportedVersions: string[];
  capabilities: ServerCapabilities;
  serverInfo: Implementation;
  instructions?: string;
}
```

The request takes optional, empty `params`. In the result, `supportedVersions` lists version strings from which the client should pick one for later requests, `capabilities` details what the server can do, `serverInfo` describes the server software, and `instructions` is the only optional field.

The obligation is uneven. Every server MUST implement `server/discover`, but a client MAY skip it and invoke any RPC directly.

Information flowing from client to server is handled differently. Client capabilities are no longer negotiated once at the start. A client MUST state them on every request, so the server knows which optional features the client can handle for that specific transaction.